**Our sales manager wants an actual Excel workbook out of Claude. What do I send to the API?**

Send a Messages API request that includes Anthropic's pre-built Excel Agent Skill, identified as `xlsx`, which creates and analyzes spreadsheets. List it under `container.skills` and enable the code execution tool, which Skills require. In Python:

```python
response = client.messages.create(
    model="claude-opus-5-6",
    max_tokens=16000,
    container={
        "skills": [{"type": "anthropic", "skill_id": "xlsx", "version": "latest"}]
    },
    messages=[
        {
            "role": "user",
            "content": "Create a quarterly sales tracking spreadsheet with sample data",
        }
    ],
    tools=[{"type": "code_execution_20260521", "name": "code_execution"}],
)
```

Any substitute for `claude-opus-5-6` must support the code execution tool. The workbook is saved in the code execution container, so take its file ID from the response and download it with the Files API.